**Setting the served version is not a no-op when nothing changes**

Setting the served version through the Claude Enterprise Plugins API does two things on each success, even if that version is already live: it sets the pin through the API again, and it cancels any wait (a version held for its content scan). No field reveals where the pin was last set, so a pipeline that must control serving sends the request on every run. Treat a pin set through the API before November 8, 2026, as set in claude.ai until you replace it this way.